Identifier-only storage is the first of three ways `/claude-api build-eval` handles production inputs for a Claude app that contain PII (personally identifiable information) that cannot sit in a repo, or that fall under a retention policy. The repo stores only identifiers, and the runner fetches the real inputs at eval time, so nothing sensitive lands on disk. Alternatively, the user pulls and anonymizes a sample personally. The third way rewrites each real input into a synthetic one with the same shape and difficulty but replaced identifying content, and the user sees the rewrites before they are used.